Two old applications share one workspace at a city transit office, and the programmer there keeps seeing progress for the wrong one. The Code Modernization plugin's early-access live progress pane follows one system at a time, chosen by its `system` option. Left unset, it takes the first system under `analysis/`, and failing that the first under `legacy/`. The programmer can set `system` in Claude Code's `/config`, or under `pluginConfigs` in settings, to a name made of letters, digits, `-` and `_`. A second option, `track`, concerns the way the system is being modernized. Its default, `auto`, follows whichever way the commands are working on the system, while `transform`, `uplift` or `reimagine` pins the pane to one of them.